**Questions and answers for reviewing an Equity Research Tear Sheet**

The S&P Global plugin in the GitHub repository anthropics/financial-services advises users to always verify LLM-generated outputs. These questions help an analyst check an Equity Research Tear Sheet against the instructions that the plugin's tear-sheet skill gives Claude.

*What belongs in the Company Header?*
It should be a compact key-value block set as a borderless table with two columns. Ticker (exchange), sector / industry and HQ sit in the left column. The right column carries the market figures: stock price, 52-week range, market cap, enterprise value (EV), shares outstanding and beta.

*Should the Business Description match the S&P Capital IQ (CIQ) summary?*
It should not. The skill treats the CIQ company summary as raw input and tells Claude not to paste it verbatim. The expected result is 2-3 tight sentences in Claude's own words, written for analysts and oriented toward a thesis.

*Why might the description skip what the company sells?*
For well-known, widely covered companies, the skill assumes that the analyst already knows the basics. The description should begin with change, meaning strategic pivots, portfolio reshaping and new growth vectors, and not read like a Wikipedia-style overview. A lesser-known company may get a brief "what they do" sentence first, followed by the dynamics that matter to the thesis.

*Four fiscal years were queried, so why are three shown?*
The skill pulls revenue, gross profit, EBITDA, net income, EPS, free cash flow, total debt and cash for 4 fiscal years, but the Financial Summary displays 3. The earliest year is used only so that year-over-year growth can be computed.